An agent in Claude Managed Agents (beta) is not limited to Opus or Sonnet, since nine further models are supported. For Haiku, use `claude-haiku-4-5-20251001` or `claude-haiku-5-5`. The Mythos options run from `claude-mythos-preview` through `claude-mythos-5`, `claude-mythos-5-1` and `claude-mythos-5-2`. The remaining three belong to the Fable family: `claude-fable-5`, `claude-fable-5-1` and `claude-fable-5-2`.